Adding structured outputs or strict tools to an existing Claude Messages API application means revisiting the code that branches on `stop_reason`, the field giving the reason generation ended. If that code names `tool_use`, `max_tokens`, `model_context_window_exceeded`, `pause_turn` and `refusal` and treats everything else as a finished answer, a rare response that fails to match the schema would fall through as if it were complete. The fix is an explicit case for `schema_enforcement_failed`, a value available on models later than Claude 5.5, that throws the response out without running its tool calls.